**I guess prompt length by counting words before each Claude call. Is there something better in the Python client?**

The Anthropic Python SDK can count the tokens for you before you make the request. Call `client.messages.count_tokens()` with `model` and `messages`, then read `input_tokens` on the object that comes back.

```python
from anthropic import Anthropic

client = Anthropic()

count = client.messages.count_tokens(
    model="claude-opus-5-6",
    messages=[{"role": "user", "content": "Hello, world"}],
)
print(count.input_tokens)  # 10
```

That example shows why a word count is a poor substitute: a single user message with the two words "Hello, world" comes to `10` input tokens with `model="claude-opus-5-6"`. Once you have sent the real request through `client.messages.create()`, its exact usage appears in the response's `usage` property.